`system_:`, spelled with a trailing underscore, is how the Anthropic Ruby SDK names the system prompt argument of a Claude API messages request. The plain spelling `system:` was avoided so that the name does not shadow `Kernel#system`, a method in Ruby itself. The argument takes an array of text blocks.

```ruby
client.messages.create(
  model: :"claude-opus-5-6",
  max_tokens: 16000,
  system_: [{ type: "text", text: "Answer as a travel planner." }],
  messages: [{ role: "user", content: "Plan two days in Lisbon" }]
)
```